# Glossary: terms that surround progress updates on Claude Platform

**Progress update.** A short note that a supported model, such as Claude Opus 5.6 or Claude Fable 5.2, writes between tool calls to say what it found and what it does next. The note is addressed to the person watching the agent. It arrives as its own thinking block, placed right before the tool call that it introduces.

**`thinking.display` set to `"updates"`.** The Messages API setting that puts text into progress update blocks, which are empty by default, while the reasoning blocks stay empty. It is in beta and works on select models only.

**`thinking-display-updates-2026-08-18`.** The beta header that each request with this setting must send.

**Interleaved thinking.** Reasoning that Claude does between tool calls. It occupies the same stretch of a conversation as progress updates but serves another purpose, since progress updates are not reasoning. The two don't exclude each other: a single response can carry interleaved thinking, progress updates, or both.

**Summary and full note.** The text that an app reads from a progress update block is a summary of a fuller note that Claude wrote.

**Output tokens.** The unit in which progress updates are billed. The charge follows the full length of the note, not the summary that the app receives, and an app that hides the updates pays for them as well.

**Claude Managed Agents.** A product on which the display setting is not available. An agent has no `thinking` field, which leaves nowhere to set `display`. The setting belongs to the Messages API alone, and an app built on Managed Agents follows an agent's progress through session events.